Someone who is close to a Claude usage limit or spend limit may wonder whether asking for help will use up what remains. It will not: neither limit is affected by a support chat. That holds for conversations in the support messenger with Anthropic's AI support bot, which is called Fin.